A manufacturer exposes a machine-maintenance server to Claude and wants to avoid restarts during shifts. Its cluster administrator asks two things about the proxy's certificate being replaced: whether that calls out to Anthropic, and whether the pods have to be bounced afterwards.

For a Claude Platform MCP tunnel (research preview) installed from the Anthropic Helm chart with programmatic access, both answers are no. The chart's `-cert-renew` CronJob, which runs `setup renew-cert`, works locally. It signs a fresh server certificate with the certificate authority (CA) already stored in the Secret, makes no API calls, and needs only the Kubernetes RBAC permissions that the chart grants.

The proxy then hot-reloads the certificate from the Secret mount. The administrator can leave a Deployment restart out of the renewal plan.